**Quick decoder for the proxy output after an MCP tunnel test, please. Which fields, which values?**

Two fields matter in the `request completed` lines from `mcp-proxy`, the proxy of the Claude Enterprise tunnel stack. Use `request_host` to find the line with your connector's hostname, then read `status`, which is your MCP server's response.

| Result | Meaning |
| --- | --- |
| `200` or `202` at the time of the request | The tunnel works |
| `401` before sign-in | Normal |
| No line, or another status for the call | Find where the request failed |

Timing counts: the success status has to match the moment of the test call, and the log command with `--since=2m` has to run within 2 minutes of that call.